Suppose a support-triage agent needs a definition that lives in a repository, and it will share a sandbox configuration created earlier. In Claude Managed Agents the developer writes the system prompt as Markdown, puts `name`, `model`, `tools`, `mcp_servers` and `skills` in YAML frontmatter above it, and saves the result as `agents/support-triage.md`. The shared environment is referenced by its existing `env_...` ID and gets no file, because a file would produce a second environment. Only a new environment is written as `environments/<name>.yaml`. The `ant` CLI command that syncs these definitions is `ant apply`.